**Catch-all deny rule in Claude Tag using `*`?**

*Coming from firewall work, I always end a ruleset with "deny everything". Same trick here?*

Not with that host. In the Claude Tag API (beta, Claude Enterprise organizations only), `*` matches every host, and a block entry can't use it. The only place for `*` is an allow entry, and that entry must list no other host:

```json
{
  "match": {"hosts": ["*"]},
  "action": {"type": "allow"}
}
```

A block entry has to name what it blocks, either as an exact host such as `example.com` or as a subdomain wildcard such as `*.example.com`. A wildcard over a top-level domain, like `*.com`, isn't a workaround, since the API refuses it. Read "Allow all hosts" in the Claude Tag documentation before you allow `*`.